**Q: I'm using Claude Code on a codebase I barely know, and it makes changes without me really understanding the reasoning. Can I get it to teach me as it goes?**

Yes, by changing the output style. Open the Claude Code settings with `/config`:

```
/config
```

Then enable either the "Explanatory" or the "Learning" output style. With one of these enabled, Claude explains the why behind its changes, so you see the reasoning along with the edits. The Claude Code team points to this setting as one way to make Claude Code a learning tool as well as a tool for writing code: it becomes useful for learning when you configure it to explain and teach.